**Replacing message matching in my Python error handler**

*For ages I've searched the exception message for words like "overloaded" to spot a busy Claude API. I assumed the Python SDK offered nothing better. Still true?*

No, and string matching on messages should go. Catch `anthropic.APIStatusError`, which covers non-2xx HTTP responses, and compare its `.type` property, the API error type string:

```python
try:
    msg = client.messages.create(...)
except anthropic.APIStatusError as e:
    if e.type == "rate_limit_error":
        ...  # handle rate limiting
    elif e.type == "overloaded_error":
        ...  # handle overload
```

`"rate_limit_error"` is the 429 and `"overloaded_error"` is the 529, which means the API is temporarily overloaded. Both are retryable, except a 429 caused by a monthly spend cap. A network failure before any response raises `anthropic.APIConnectionError`, which needs a separate `except` clause.